How is a struct built when there is nothing left to set on it? The question comes up in v2 of the Claude API Go SDK (API version `2026-10-21`), where required one-value `Type` fields are constants and some structs had no other field. Inside a union, point the member field at an empty literal:

```go
OfAlwaysAllow: &anthropic.BetaManagedAgentsAlwaysAllowPolicyParam{}
```

Such a struct also has a constructor in v2, which for this beta type is `NewBetaManagedAgentsAlwaysAllowPolicyParam()`.